**The `role` field of a failed storage check**

`role` is a field on each failed storage check (`BetaGoogleManagedStorageFailedCheck`) in the Claude API's beta Google-managed data controls, which cover customer-owned Cloud Storage buckets for Claude on Google Cloud's Agent Platform. Anthropic uses accounts to reach the end customer's bucket, and on a check about one of those accounts, `role` names that account's kind of access. The values are `ingest`, `read`, `maintenance`, `media_erasure` and `verify`. Any other check has `role` set to `null`. Anthropic may add values to this list.